**Q: The Share menu on my Claude project says "Project sharing is turned off by your administrator." What can I still do?**

That message means an Owner has turned project sharing off for you. Owners can disable it for the entire organization and, on Enterprise plans, for specific roles as well.

While it's off, you can open the "Share" menu but can't add new users or groups. You can still change or remove access that already exists. Projects that were shared earlier stay shared, and the users who have access keep it. One exception applies when sharing is off organization-wide: public projects become private, so access that came only from public visibility ends. Contact your admin if you need to share a project. This concerns classic projects on Team and Enterprise plans.